Harvey uses Claude Managed Agents to coordinate complex legal work such as long-form drafting and document creation. With dreaming, the scheduled process that reviews sessions and curates agent memory, Harvey's agents remember what they learned between sessions, including filetype workarounds and tool-specific patterns. Anthropic's May 19, 2026 announcement reported that completion rates went up about 6x in Harvey's tests.